**Q: What can I put in my JavaScript to work out why a Zoom web join fails, or why mic and camera aren't working?**

The Zoom plugin for Claude (Anthropic's knowledge-work-plugins repository) has a recipe for each in its SDK logs reference. For Web SDK join failures, enable verbose logging, log the signature and meeting number, and pass `success` and `error` callbacks to `client.join`:

```javascript
ZoomMtg.setLogLevel('verbose');
console.log('Signature:', signature);
console.log('Meeting:', meetingNumber);
client.join({
  // ...params
  success: (res) => console.log('Join success:', res),
  error: (err) => console.error('Join error:', err)
});
```

For audio or video issues, filter the device list for `audioinput` and `videoinput`, then check each permission's `state`:

```javascript
const devices = await navigator.mediaDevices.enumerateDevices();
console.log('Audio inputs:', devices.filter(d => d.kind === 'audioinput'));
console.log('Video inputs:', devices.filter(d => d.kind === 'videoinput'));

const micPermission = await navigator.permissions.query({ name: 'microphone' });
const camPermission = await navigator.permissions.query({ name: 'camera' });
console.log('Mic:', micPermission.state);
console.log('Cam:', camPermission.state);
```